Claude skills, the packaged approaches that Claude loads for matching tasks, can work in combination. When a task requires multiple areas of expertise, the relevant skills combine automatically and coordinate with one another. The user doesn't have to specify each skill in the request. Skills are available on Free, Pro, Max, Ultra, Team and Enterprise plans and depend on Code execution and file creation being turned on.